The shortlist cutoff in Claude API cost optimization removes two kinds of lever: those whose savings ceiling is a small fraction of the bill, and those that would not repay the paid runs and effort required to validate them. On any given workload, most levers fall below it. When the bill is small, every lever may fall below it, and "nothing here is worth changing" is then reported plainly as a successful finding.